Messages and Message Batches are two related APIs within the Claude API. The Messages API sends messages to Claude for conversational interactions. The Message Batches API processes large volumes of those same Messages requests asynchronously, with a 50 percent cost reduction. Their endpoints, in that order, are:

```http
POST /v1/messages
POST /v1/messages/batches
```

The cost reduction belongs to the batch endpoint and comes with asynchronous processing.